**How to sequence a Zoom Cobrowse build for customer support**

The Zoom Cobrowse SDK lets support agents view and assist a customer's browser. The partner-built Zoom plugin in anthropics/knowledge-work-plugins lists five next steps in its customer support co-browsing guide. They appear here in that order, with related advice from the same guide placed alongside.

1. **Review the Get Started Guide.**
2. **Set up the auth server** using JWT authentication. This server generates the tokens for customers and agents.
3. **Integrate the customer page.** The guide's advice on disclosure and consent is to tell the customer what the agent can see, show an "Agent is viewing your screen" banner, get explicit consent before starting, and let the customer end the session at any time. If a page refresh disconnects the session, implement an auto-reconnection pattern.
4. **Deploy the agent portal.**
5. **Test privacy masking,** which hides sensitive customer data from the agent. Should an agent see such data, verify that the `.pii-mask` CSS class is applied to the sensitive fields.

Teams that keep cases in Salesforce can also follow the guide's example for logging a session to a case. It calls `salesforce.cases.update` with four custom fields:

```javascript
async function logToSalesforce(caseId, sessionData) {
  await salesforce.cases.update(caseId, {
    Cobrowse_Session_Date__c: new Date(),
    Cobrowse_PIN__c: sessionData.pin,
    Agent_Id__c: sessionData.agentId,
    Session_Duration__c: sessionData.duration
  });
}
```

The date field is set with `new Date()` when the function runs. The PIN, agent ID and duration are read from the `sessionData` argument.